**Q: Should my eval runner dump some special JSON for the hill-climb report to pick up? Happy to add it, just tell me the format.**

There is nothing to add. The report builders in the claude-api skill's `/claude-api hillclimb` workflow read files that each round has already written in the flow directory: `summary.json`, `results.jsonl`, the `traces/` folder and the `change.*` files describing that round's change. Point the builder at `.claude/hillclimb/<flow>/` after the runner exits and it works from those.

On the output side, you get one more file besides the HTML. The full viewer (`build-report.mjs`) and the lite builder (`build-report-lite.mjs`) each write `trajectory/scores.tsv`, so that file appears whichever of the two you ran.